**Three files requested, none saved**

Kenji builds a website mockup generator that appears inside Claude. His "Export all" button sends an HTML page, a stylesheet, and `main.js` together. Testers click it and see no confirmation prompt, and not even the HTML page arrives.

The generator is an MCP App, an MCP server's interactive UI, and it exports with `app.downloadFile` from `@modelcontextprotocol/ext-apps` 1.1.2 or later. One request can carry several files in `contents`, but Claude accepts or refuses them together. `.js` is on Claude's blocked list of extensions, and a single refused file makes Claude refuse the whole request. The download dialog doesn't appear, and the result has `isError: true`.

That value alone doesn't reveal the cause, because a user's cancellation produces it too. The missing dialog is the cue to check file types. Kenji removes `main.js` from `contents` so that it no longer blocks the request.